A dental practice manager receives a pitch from a company selling appointment software and wants a disciplined way to judge it before saying yes. The Operations plugin in Anthropic's GitHub repository anthropics/knowledge-work-plugins has a skill for this called `/vendor-review`. It evaluates a vendor through structured analysis of four things: cost, risk, performance and fit. The review ends in a recommendation, so the manager gets a decision as well as observations.

The plugin is primarily designed for Cowork, Anthropic's agentic desktop application, and also works in Claude Code. It installs with:

```bash
claude plugin marketplace add anthropics/knowledge-work-plugins
claude plugin install operations@knowledge-work-plugins
```

She then types the command followed by an argument. The argument hint is `<vendor name or proposal>`, so either the company's name or its proposal can come after `/vendor-review`.